**"Agent", "proxy profile" and "proxy rule" in Claude Tag event names**

Activity Feed event names for Claude Tag use three terms of their own. An *agent* is a Slack channel or Slack workspace. A *proxy profile* is a Claude Tag Bundle. A *proxy rule* is either a domain entry or the hosts and paths that get a Bundle credential. So `ccr_agent_proxy_profile_bound` is about a Bundle being attached. The Claude Tag API, whose changes record these events, is in beta for Claude Enterprise organizations only.